**Q: I like to plan my Pinterest posts several days ahead across a few boards. I take it MakeBox for Pinterest can lay that out in Claude and let me shuffle things afterward?**

Yes to both. The `plan-pin-schedule` component of the MakeBox for Pinterest plugin plans a Pinterest content calendar that spans days and boards. Each Pin that you approve is then scheduled with MakeBox for Pinterest. The component also manages the queue of scheduled Pins, where it can move a Pin, cancel one, or review results. Approval remains part of the process, since the Pins it schedules are the approved ones.